On her first day reading an unfamiliar codebase, a student contributor named Mei wants to trace one run from start to finish, and she doesn't know which file to open first.

For Claude Code Action (repository anthropics/claude-code-action), the file is `src/entrypoints/run.ts`. It is the single entrypoint, and it orchestrates the run in four stages:

1. Prepare, which covers auth, permissions, the trigger check, and branch and comment creation.
2. Install the Claude Code CLI.
3. Execute Claude through functions from the `base-action/` directory.
4. Clean up, which means updating the tracking comment and writing the step summary.

Mei might expect the third stage to launch `base-action/` as a separate program, but `run.ts` imports those functions directly rather than running them as a subprocess. Two jobs sit outside this file: SSH signing cleanup and token revocation are separate `always()` steps in `action.yml`.